# Questions and Answers: Claude Plugins and Local MCP Servers

**What kinds of servers can a Claude plugin contain?**
A plugin can bundle MCP servers (MCP is an open standard) of either type. It may hold remote servers, local servers, or both together.

**If I add a plugin, where will it work?**
That depends on what the plugin references. When it points to a remote MCP server, adding the plugin makes it available everywhere. When it points to a local MCP server, it works in Cowork and Claude Code.

**Can I use a plugin with a local MCP server in chat?**
No. Chat is the exception for plugins that reference a local MCP server.

**I wrote a tool that runs on my laptop. How do I connect it to Claude?**
Something you built that runs locally is connected as a desktop extension, which is Claude's way of reaching tools through the Claude Desktop app. It will be available in Claude Desktop and Claude Code.

**Are those the same places where a local plugin works?**
The two lists overlap only in part. A desktop extension is available in Claude Desktop and Claude Code. A plugin referencing a local MCP server works in Cowork and Claude Code, and not in chat.

**Where do I learn to build my own connector?**
For a local connector, read the MCPB guide. For a remote connector, which reaches Claude through the web, read the connector building docs.